**Four mistaken beliefs about the Claude Files API in Go**

**"An expiry can be extended if the file turns out to be needed longer."** It cannot. In the Claude API Go SDK the lifetime is chosen during upload, through the `ExpiresInSeconds` field of `anthropic.FileUploadParams`, for example `ExpiresInSeconds: anthropic.Int(86400)`. Once the upload is done, that choice is fixed.

**"An expired file is merely skipped when a message mentions it."** The message fails. Any Claude API message that references an expired file is affected.

**"Expired means deleted."** Expiry offers no guarantee of deletion. Anyone who plans to rely on it for data handling should first read the File expiration section at `https://platform.claude.com/docs/en/build-with-claude/files.md`.

**"The Files API needs its beta header, and the call is `Create`."** Both halves are wrong. `files-api-2025-04-14` belongs to the beta period, which has ended. Older Go code that sends it can be migrated to `client.Files` with no beta header on SDK 1.65.0 or later. Keeping the header has a visible effect, because such requests get a file's expiry time back only when an expiry was set. As for the method, it is neither `Create` nor `New`. The name is `Upload`, and the service's other four methods are `List`, `Delete`, `Download` and `GetMetadata`.